**Q: Does one workspace per tenant isolate Claude Files API uploads the same way on AWS and Google Cloud?**

No. On both platforms, your cloud provider's IAM (identity and access management) controls access to workspaces, and the two behave differently.

On Claude Platform on AWS, an IAM policy can name a specific workspace and grant or deny access to it.

With Claude Models on Google Cloud (Anthropic managed), an IAM role applies to every workspace in the Google Cloud project. Workspaces within one project don't limit who can read, use or manage their resources, so splitting tenants into several workspaces of the same project does not restrict who reaches their files.

Since Files API files are scoped to the workspace, check these access rules before relying on workspaces for tenant separation on either platform.